**Is Outlook part of Claude's cross-app feature, or is it only for documents and spreadsheets?**

Outlook is included. Claude for Outlook takes part in Microsoft 365 cross-app mode alongside the Excel, PowerPoint, and Word add-ins, so email can feed into work in the other apps. One example is opening an attached letter of intent in Word with the Outlook thread already loaded as context. Another is pulling figures from an email thread into an Excel model you have open. In Outlook, Claude can reach only the email or event that is currently open. The feature needs a paid Claude plan, a direct Claude account sign-in, and "Let Claude work across files" turned on in each add-in's Settings.